A classic project is the earlier kind of project in claude.ai chat and Cowork. It groups conversations and reference files. It has no threads and no Project coordinator, which distinguishes it from a Claude Code project (public beta on Pro, Max, Ultra, Team, and Enterprise plans), where Claude coordinates work from one conversation and starts a thread for each task.